**The `tools` array in a Message Batch request**

`tools` is an optional array in the `params` of each request submitted to the Claude Message Batches API (`POST /v1/messages/batches`). It holds definitions of tools that the model may use. For client tools, which your own code runs, the model may respond with `tool_use` content blocks that represent its use of a tool. You then run the tool with the input that the model generated. Sending the outcome back to the model, in `tool_result` content blocks, is optional. Server tools follow their own behavior instead.